A Go developer at a language-learning company has two jobs to move to Claude Sonnet 5.6: grading essays, and writing one-line flashcard hints, which previously ran without thinking. She wants a sensible starting setting for how hard the model works on each.

That control is `output_config.effort`, spelled `OutputConfig.Effort` in Go and C# and `outputConfig.effort` in Java and PHP. It has five levels. Essay grading should begin at `medium`, the default on Claude Sonnet 5.6. The hints should begin at `low`, the starting point for code that ran without thinking.

She should leave `max` for the end of her tests. At that level, Claude Sonnet 5.6 can use many more tokens without a better result. It can also reach `max_tokens` (`MaxTokens` in Go) and return no text, which would leave a student with an empty grade.